**Q: Should every need in our startup get its own dedicated agent?**

No, at least not in the approach Anthropic lays out in "Building AI agents for startups" (November 3, 2025). The article advises building foundational agent capabilities that tackle multiple problems, rather than creating a separate solution for each need. It calls these multi-purpose capabilities and places them in the scaling phase, after a startup's first agents are doing real work and have earned the team's trust. Its example is one personalized-outreach capability that serves recruiting, marketing and investor follow-up alike, instead of three unrelated tools built one at a time.